Large sessions are at risk if an old release of self-hosted Claude Managed Agents is redeployed on Kubernetes with its chart's 4 GiB memory limit: any session holding a thread above 512 MiB comes to a permanent end. Carrying the current limit back avoids this, and that limit is `6Gi` for deployments that never adjusted it. The place for it is the old server values file, under `server.resources.limits.memory`, and this edit comes first.